At a travel booking company, the test runners live on a long-running Kubernetes fleet, while CI jobs run on other machines. Site reliability engineer Andrés has no shared disk between them, so his test can't see the reply files.

The standard way to test a Claude Code self-hosted environment (public beta on Team and Enterprise plans) assumes that the runner and the test script share a host. A Stop hook, which runs when Claude finishes a turn, appends the final reply to a local file. When the runners are on separate infrastructure, you swap that file write for a POST to an endpoint that the test driver listens on.

```sh
# Same host
jq -r '.last_assistant_message // empty' >> "$E2E_REPLY_DIR/$sid.txt" 2>/dev/null

# Separate infrastructure
jq -r '.last_assistant_message // empty' | \
  curl -fsS -X POST --data-binary @- "$E2E_REPLY_URL/$sid" >/dev/null 2>&1
```

`$sid` is the session ID. Andrés installs the hook only on test runners.